**The "Forgiving command" example**

The "Forgiving command" is a sample Claude Code slash command in the marketplace-considerations reference of the command-development skill (plugin-dev plugin), written to anticipate user mistakes. It compares its first argument, `$1`, with common typos of "help" and shows help in response:

```markdown
if [ "$1" = "hlep" ] || [ "$1" = "hepl" ]; then
  Did you mean: help?

  Showing help instead...
  [Display help]

  Exit.
fi
```

For an option it does not recognize, the command reports the error, suggests valid options with the most similar one marked, points to its `help` argument and exits.